Claude for Foundation Models, a Swift package currently in beta, handles App Attest on behalf of iOS and macOS apps that call the Claude API from the device. The first time the app uses Claude on a device, the package runs the attestation flow automatically, and afterward it requests new access tokens as earlier ones expire. The developer has no attestation code to write. Two cautions come with the beta status: the package requires the OS 27 betas, and its APIs might change while the beta lasts.